**Q: We may not have Seer on our Sentry organization. What does the Sentry triage quickstart's agent do in that case?**

The run continues. The agent in the Sentry triage quickstart for Claude Managed Agents calls the Sentry MCP tool `analyze_issue_with_seer` for its top-ranked issues, asking Seer for root-cause analysis and remediation guidance. If Seer is unavailable for the organization, the agent stops retrying and carries on with model hypotheses that are clearly labeled as such. Either way it writes the one-page `TRIAGE_REPORT.md`, which states Seer's availability explicitly and includes evidence, root cause and remediation guidance.